Under "Don't report these", the REVIEW.md of anthropic-sdk-typescript names a missing runtime check of an API response, a missing runtime type check of input the caller's types cover, and missing client-side validation. Reviewers are also told not to suggest one as an idiom or for robustness. Two exceptions apply: a value that decides a security or permission question, and reading into an error body that may not be an object, where that read would otherwise throw, though the fields it reads still pass through as-is.